**Other local users and an srt-granted profile**

A person at another account on the same computer can, by running a sandboxed command, read the per-user tools, configuration files and `--include` directories of a profile granted under Anthropic Sandbox Runtime (srt) on Windows (alpha), provided that person can use the sandbox. Their session can also read a project root that has a kept write grant, but cannot write to it. The cause is that srt grants access to its sandbox group, and both that group and the sandbox account are shared by the whole machine.